**Why does my loop over `sources` break on `instructions`?**

*"I iterate through `sources` in the Claude Tag Slack workspace response and read `type` on each member. It works until it hits `instructions`. What's different?"*

`instructions` is an array there. In the documented example response of the Claude API's beta Get Slack Workspace endpoint, `sources`, which names the level each value comes from, has one member per setting. Five are single objects with a `type`, such as `"slack_channel"` alongside a `slack_channel_id`. The `instructions` member is a list of those objects. This excerpt of `sources` shows both shapes:

```json
{
  "instructions": [
    {
      "slack_channel_id": "slack_channel_id",
      "type": "slack_channel"
    }
  ],
  "model": {
    "slack_channel_id": "slack_channel_id",
    "type": "slack_channel"
  }
}
```

Read `type` on each element of the `instructions` array.